**Q: Which knob makes a long generation pause earlier in time? Is it `max_tokens`?**

It's the server timeout. With Resumable Messages (beta header `resumption-2026-10-08`), the API can pause a turn and return a resumption token when a response stops at `max_tokens`, at the server timeout, or with `pause_turn`. `max_tokens` bounds output length, while the server timeout is the one that bounds time. Shorten it if a request can't run for 60 minutes in your environment.

A response that reaches it stops with `server_timeout`. If `stop_details.resumption` has the type `available`, send the token back to continue the turn. If your client limits the duration of a whole request, set that client timeout to the server timeout or higher, so that it waits for the response.